**Q: I finished the OAuth flow for an MCP server and have an access token. What's the least I must send to store it in a Claude API vault?**

Call the beta endpoint `POST /v1/vaults/{vault_id}/credentials` with an `auth` object of type `"mcp_oauth"` and two required fields. `access_token` is the OAuth access token that gets sent to the MCP (Model Context Protocol) server. It must be 1 to 8192 characters long and can't contain control characters, so strip any trailing newline. `mcp_server_url` is the URL of the MCP server that the credential authenticates against, 1 to 2047 characters long.

```json
{
  "auth": {
    "type": "mcp_oauth",
    "access_token": "YOUR_ACCESS_TOKEN",
    "mcp_server_url": "https://mcp.example.com"
  }
}
```

The remaining `mcp_oauth` fields, `expires_at` and `refresh`, are optional.